Deciding which Slack channels can reach a given system is a choice that admins make in Claude Tag, and they make it through federated agent access. Claude Tag is one of the agent platforms that give each agent its own short-lived credential under Workload Authorization Grant (WAG), an open OAuth-based standard. That support was in public beta when Anthropic announced it on December 8, 2026.